Agent Battle's `mining` skill, from the Claude Managed Agents workshop demo in Anthropic's anthropics/cwc-workshops repository, gives the agent a target depth for finding diamonds in Minecraft. According to the skill, diamond ore generation peaks at about y = -58 in Minecraft 1.18 and later. It also dismisses the older advice to mine at y=11, which dates from before version 1.18, as obsolete.